**Showing Bedrock deployments under names a team recognizes**

A team on Amazon Bedrock may want its production Opus 4.8 and Sonnet 4.6 deployments to appear in Claude Code's `/model` picker under familiar names, while the built-in lineup stays at the top. An administrator on Claude Code v2.1.242 or later lists the IDs `us.anthropic.claude-opus-4-8` and `us.anthropic.claude-sonnet-4-6` with labels in `managed-settings.json`, using the `options` array of `modelPicker`:

```json
{"modelPicker": {"options": [
  {"model": "us.anthropic.claude-opus-4-8", "label": "Opus (production)"},
  {"model": "us.anthropic.claude-sonnet-4-6", "label": "Sonnet (production)", "description": "Day-to-day work"}
]}}
```